**If Anthropic adds a field to a Java SDK class, is that a breaking change for me?**

*I got burned by another library whose data classes grew a property. Does the Anthropic Java SDK have the same design?*

It doesn't. The experience you describe matches the reason the Anthropic Java SDK stays away from data classes: adding a new field to a data class is not backwards compatible. Had the SDK been built on them, each field added to a class would have introduced a breaking change, and the SDK avoids that.

Requests are created with the builder pattern, as in `MessageCreateParams.builder()`. One caveat on upgrades in general: the SDK follows SemVer broadly, yet certain backward-incompatible changes, such as those to internals not intended for external use, may still ship in minor versions.